**Am I stuck with the data choice I made in Claude?**

*When I set up my Claude Max account I agreed to let my chats help improve the model. I figured that was a one-time decision and locked in for good. Is it?*

It isn't locked. On Claude's consumer plans, such as Free, Pro and Max, Anthropic says you maintain full control and can adjust your privacy settings at any time. Keep in mind that allowing use of your chats and coding sessions is only one of the cases in which Anthropic may use them to improve its models. The others are conversations flagged for safety review, materials you explicitly provide (for example through the thumbs up/down feedback button), and other explicit opt-ins such as the Trusted Tester Program.